**Idle cleanup is off, so session files should survive a database restore of self-hosted Claude Managed Agents, right? Or is there still something to save?**

There is still something to save. Starting the sandboxes after a restore permanently deletes the `/workspace` files of sessions created since the backup, even with idle cleanup off. Before that step, copy what you want to keep into one `.tar` file per session.

Which sessions are exposed depends on the procedure:

- **Restore:** the sessions created since the backup.
- **Redeploy of 0.16.x or earlier:** every session that ran after the upgrade, no matter when it was created.

In the redeploy case, an old session that ran again after the upgrade needs its files copied too.